Volunteers using a wilderness first-aid trainer sometimes hit a declined answer mid-scenario, and the app's author currently shows a "try again" button. The author would prefer that another model quietly take the question.

Server-side fallback, a beta feature of the Claude API, retries a refused request on another model. Two pieces switch it on together: the beta header `server-side-fallback-2026-07-01`, and the `fallbacks` field in the call to `beta/messages/create`. Sending the header alone has no effect, because a request that lacks `fallbacks` never falls back.

The field holds either the string `"default"` or a list of named models:

```json
{ "fallbacks": "default" }
```

The trigger is narrow. A fallback runs only when a safety classifier refuses the request, so the trainer still needs its own handling for every other kind of failure.